**Two routes to your telemetry collector**

Data headed for your collector can leave Claude Desktop on 3P by different proxies, depending on what produced it. Metrics and logs from Claude Code share the single proxy that carries inference. Events produced by the app go by the app proxy, taken from a pinned key (`egressProxyUrl` or `egressProxyPacUrl`) or, failing that, from the operating system's settings. Both streams are part of OpenTelemetry export.